# Annotated intake form for a new EFS end customer

A company that offers Enterprise Frontier Safeguards (EFS) to its own customers, called end customers, can use a short form like this one at signup. Each field has a note on why it matters. The EFS requirements cover who may be served, how many user profiles to create, and which organization carries the traffic. The first two vary with each offering's classification, so the form asks about that early.

**Field 1: Is the request about EFS or zero data retention (ZDR)?**
For ZDR, set this form aside and begin by checking which end customers are eligible.

**Field 2: Is the offering classified as promptable or non-promptable?**
Answer per offering, since one product can contain both kinds.

**Field 3: Is the customer eligible today?**
For a promptable offering, EFS is limited to customers who are eligible at the time you first serve them. For a non-promptable offering on Claude Platform, every customer can be served, and eligibility matters only for those who store their own safety data and review their own Safety Cases.

**Field 4: If a promptable customer is not eligible, what do they get?**
Record "standard data retention and human review." The customer can still be served on those terms, without EFS.

**Field 5: Does the customer serve Claude to customers of its own?**
In a promptable offering, "no" means one user profile for this customer and "yes" means two. In a non-promptable offering on Claude Platform, a single profile marked as non-promptable can cover the customer, unless it belongs to the group that must be eligible. Each member of that group gets a separate profile.